**No confirmation text on successful tab calls**

A click result can pair a line like `Clicked element ref_5.` with tab information, but adding a similar confirmation after successfully closing a tab gets the request rejected with `invalid_request_error`. In the browser use tool, the Claude API produces what Claude sees for tab operations from the `browser_state` block, so that single block must be the entire `content`. Opening a tab has an extra condition: one `tab_opened` state change, no more and no fewer, matching the tab marked active. The members bound by the single-block shape are `list_tabs`, `close_tab`, `switch_tab`, and `new_tab`.